"Good" interaction samples form the layer of a Claude API support prompt that is written after the static content. Static content means the fixed company and product information, such as coverage lists and a customer service number. With that in place, Anthropic advises adding at least 4–5 samples, each a short exchange that shows a customer's message and a desirable reply. Their job is to guide Claude's responses. The Acme Insurance chatbot, Anthropic's worked example in Python, includes five of them.